The highest value that `skills.max_name_chars` (`CMA_SKILLS__MAX_NAME_CHARS`) can take on a self-hosted Claude Managed Agents server is `255`. The setting gives the longest `name` that a `SKILL.md` file can have, and it starts at `64`. A neighboring setting, `skills.max_description_chars` (`CMA_SKILLS__MAX_DESCRIPTION_CHARS`), does the same for the file's `description` and defaults to `1024`.